**Q: I'm updating my MCP client to spec version 2026-07-28. My plan is to keep calling `resources/subscribe` for file updates and keep using the HTTP GET endpoint. Is that still right?**

No, that design is out of date. Version 2026-07-28 of the Model Context Protocol (MCP) specification replaces both the former `resources/subscribe` RPC and the HTTP GET endpoint with one method, `subscriptions/listen`. Your client sends that request, and the server answers with a long-lived stream of notifications. To follow particular resources, list their URIs in the `resourceSubscriptions` field of the request's `notifications` filter. The stream then delivers `notifications/resources/updated` for those URIs.